**When `reason` is missing from `platform_oauth_connection_revoked`**

The `reason` field on the `platform_oauth_connection_revoked` activity (Claude API, `GET /v1/compliance/activities`) explains why an OAuth app's connection was revoked, but it is optional. It is absent in four cases: a person revoked the connection directly (the `actor` says who), the app itself revoked it, a system actor revoked it for a reason that isn't listed, or the record is an older one. The schema lists `superseded`, `refresh_token_reused` and `unspecified`, though `unspecified` is never recorded. More values may be added over time, so treat one you don't recognize as another reason.